Copy can be well written and still work against a brand's positioning, make claims that differ from approved messaging, or drift from the defined value propositions and key themes. Testing for those three kinds of mismatch is the job of the Messaging Pillars dimension. It is one of four dimensions that the `brand-review` skill, in the Marketing plugin of Anthropic's anthropics/knowledge-work-plugins repository, evaluates when brand guidelines are configured.